# Worked example: reconciling PayPal against QuickBooks

Two PayPal items from the gotchas reference of month-end-prep, a skill in Anthropic's small-business plugin, show how Claude is told to reconcile PayPal with QuickBooks.

Before matching anything, Claude separates inflows (positive amounts) from outflows (negative amounts).

**Item A: –USD 89.00 on March 18.** The mistaken handling flags this outflow as having no matching QuickBooks deposit and calls it a possible missing transaction. It is a refund to a customer. The reference notes that a PayPal refund appears as a negative transaction in the settlement report and should match a QuickBooks credit memo, not a deposit. Claude matches negative processor amounts against credit memos or refund transactions, and flags an unmatched negative only if no credit memo exists in QuickBooks.

**Item B: USD 500.00 in PayPal, USD 484.80 deposited in QuickBooks.** The mistaken handling reports a delta of USD 15.20 as a reconciliation error. That amount is PayPal's 3.04% processing fee in this example, and it is expected and correct. QuickBooks often records the net bank deposit after PayPal fees, while PayPal's transaction report shows the gross sale amount, so a gross-to-net comparison always differs by the fee.

The skill has Claude use the net payout from the PayPal settlement report instead:

```
net payout = transaction_info.transaction_amount.value
             minus transaction_info.fee_amount.value
```

Here USD 500.00 minus USD 15.20 is USD 484.80, equal to the deposit. Because the delta after fee adjustment is under USD 0.50, the item is marked RECONCILED.